The retention setting `risk_detection.retention_age` carries a warning in self-hosted Claude Managed Agents. It tells the server how long to keep the reviews and past checks produced by risk detection, the feature that flags risky agent sessions. About a minute after you apply the change, deletion begins. Turning off risk detection at that point doesn't halt it, because the deletion continues with the feature off. Deleted reviews and past checks can't be brought back.